Every client engagement at Daniel's consultancy gets its own Slack channel. He wants his onboarding script to add the channel to the firm's Claude setup, and his offboarding script to take it out again.

Claude Tag's Slack channel resource covers that whole life cycle. In the Anthropic TypeScript SDK it is the beta resource `client.beta.organization.claudeTag.slackChannels`. `create` (POST) and `list` (GET) use `/v1/organizations/claude_tag/slack_channels`. `retrieve` (GET), `update` (POST) and `delete` (DELETE) take an `id` first and use `/v1/organizations/claude_tag/slack_channels/{id}`.

```typescript
const added = await client.beta.organization.claudeTag.slackChannels.create({ ...params });
const gone = await client.beta.organization.claudeTag.slackChannels.delete(id, { ...params });
```

`create`, `retrieve` and `update` each return `BetaClaudeTagSlackChannel`. A listing comes back as `BetaClaudeTagSlackChannelsPageCursor`, and a deletion as `BetaClaudeTagDeletedSlackChannel`. `params` stands for the request parameters.